A user who asks Claude for figures from a 10-K, a contract clause or a report's key points may want to know where in the PDF the answer originated. The connector that addresses this is CiteLLM. According to its Claude marketplace listing, each such answer is delivered with a precise citation, meaning the page and passage it was drawn from, shown as a highlight inside an interactive viewer.